Before approving a design, an engineering manager named Owen asks which parts of it rest on finished features. The design uploads data files to Anthropic and has Claude write analysis code that runs on them.

Two features of the Claude developer platform are involved, and their status differs. According to the Building blocks README in Anthropic's `anthropics/cwc-workshops` repository, code execution is generally available. It is the feature in which Claude writes code and Anthropic runs it in a sandbox. The Files API, which handles the upload, is in beta, identified as `files-api-2025-04-14`.

Owen's review can therefore list one generally available piece and one beta piece. Those labels come from workshop materials that are not maintained. To watch both features working together on a CSV, he can run the first workshop program:

```bash
python 01_code_execution.py
```